`hook-linter.sh` is the linting script in the hook-development skill of plugin-dev, the toolkit for developing Claude Code plugins. It checks hook scripts for common issues and for violations of best practices. One script is required as an argument, and more can follow:

```bash
./hook-linter.sh <hook-script.sh> [hook-script2.sh ...]
```

A shell pattern lints several scripts at once:

```bash
./hook-linter.sh ../examples/*.sh
```